The report-builder skill, part of Anthropic's Small Business plugin, states that having no connectors at all is "a supported path, not a failure." In that case Claude asks the owner for a CSV or XLSX export, reads it, and builds the identical report from the file. The skill offers plain wording for the moment: "I don't see a connected data source. Export the sales report from your system and drop it here — I'll build the same report from that."